**`agent_toolset_20260401`**

`agent_toolset_20260401` is the built-in toolset of Claude Managed Agents. It contains eight tools: bash, read, write, edit, glob, grep, web_fetch and web_search. The toolset accepts a `permission_policy` inside its `default_config`, and the value `always_allow` lets the agent run the tools without round-tripping for confirmation. In the Anthropic Python SDK, it is listed in the `tools` argument of `client.beta.agents.create`:

```python
tools=[
    {
        "type": "agent_toolset_20260401",
        "default_config": {
            "enabled": True,
            "permission_policy": {"type": "always_allow"},
        },
    }
]
```